**Q: My understanding is that `sec-default`'s hooks on file, process and tool-call events stay dormant until someone loads a personal plugin module. Do I have that right?**

Yes, for the copy of `sec-default` built into Claude Code. Its hooks on `tool.call`, `tool.run`, `agent.call`, `prompt.submit`, `fs.write`, `fs.stat`, `fs.list`, `process.run` and `process.spawn` read as absent until a `user`-tier module loads. The `user` tier is where the plugins a person installs sit, beneath the organization's prepend tier and above its append tier. From the moment such a module loads, each of those nine events runs its chain of hooks.